# Timeline of INC-2034, a Fictional Incident in the On-Call Kit

`INC-2034.md` is one of the made-up incident threads that Anthropic's `anthropics/oncall-kit` GitHub repository keeps as test fixtures in `test-fixtures/corpus/threads/`. Its heading reads "INC-2034 — 2026-06-30 (FICTIONAL — test fixture)", so nothing in it records a real outage. The file is written as a short incident-channel conversation between an alerting bot and one responder, Priya Shah, who takes a `runner-capacity` alert from triage to resolution.

**2026-06-30, 22:52.** The account `alerts-bot` posts that `runner-capacity` is firing and points readers to `#ci-alerts`.

**Acknowledgement.** Priya Shah replies "on it." on the same date.

**First checks.** She lists three things to examine: the `runner.available` metric broken down by pool, the autoscaler logs, and a command that she marks as read-only:

```
kubectl get nodes | grep NotReady
```

**Second check.** Her next message says that she compared node image and driver versions against the last known good ones.

**Diagnosis.** The thread then names the cause: "root cause: autoscaler stuck on cloud API errors."

**Fix.** The remedy is stated in one line: "fix: restart autoscaler."

**+26m.** In the final message, stamped `+26m`, she writes "metrics back to baseline. resolving."

The messages between the acknowledgement and the resolution carry no timestamps of their own. The whole thread is seven messages long, one from the bot and six from the responder. The file opens with a 2026 Anthropic PBC copyright comment and an Apache-2.0 license identifier.